An HR assistant packaged a Word letter template and an Excel lookup table with her reusable onboarding instructions. In Chat, Claude replies that it can't open the template. She is using Claude Desktop in Claude for Government, where that package is a skill.

To open Word, Excel and PowerPoint files inside a skill, Claude in Chat needs a feature called **Advanced file analysis in Chat**. Part of that feature downloads in the background, so her first move is to wait a few minutes and try again. If Claude still can't open the file after that, she should ask her administrator.